**Q: I'm new to administering our Claude Team plan and have been asked to remove single sign-on altogether. Which buttons do I actually click?**

Open claude.ai/admin-settings/organization (Claude Console organizations use platform.claude.com/settings/identity), then follow this order:

1. Turn off **Require SSO for Claude** and **Require SSO for Console** if they're on. Otherwise, people can be blocked from signing in until the change takes effect.
2. In the **Authentication** section, click "Manage SSO".
3. Under **Danger zone**, select "Delete connection".
4. Type DELETE CONNECTION to confirm.

Be certain before the last step, because deleting the single sign-on (SSO) connection can't be undone. Everyone with an email address on your verified domains is signed out and returns through an email login link.